**Worked example: a typed result from a plain schema in TypeScript**

Suppose an app needs four fields from a sales email and the developer wants to describe them in plain JSON Schema. Structured outputs on the Claude API make the response follow that schema, and the TypeScript SDK has a helper for passing it: `jsonSchemaOutputFormat()`, imported from `@anthropic-ai/sdk/helpers/json-schema`.

```typescript
import { jsonSchemaOutputFormat } from "@anthropic-ai/sdk/helpers/json-schema";

const client = new Anthropic();

const response = await client.messages.parse({
  model: "claude-opus-5-6",
  max_tokens: 1024,
  messages: [
    {
      role: "user",
      content:
        "Extract the key information from this email: " +
        "John Smith (john@example.com) is interested in our Enterprise plan " +
        "and wants to schedule a demo for next Tuesday at 2pm."
    }
  ],
  output_config: {
    format: jsonSchemaOutputFormat({
      type: "object",
      properties: {
        name: { type: "string" },
        email: { type: "string" },
        plan_interest: { type: "string" },
        demo_requested: { type: "boolean" }
      },
      required: ["name", "email", "plan_interest", "demo_requested"],
      additionalProperties: false
    } as const)
  }
});

console.log(response.parsed_output);
```

The helper's return value is assigned to `output_config.format`, and the method called is `client.messages.parse()`. The parsed object is then available as `response.parsed_output`.

Because the schema is written inline and ends in `as const`, TypeScript infers the result type from it. Here `parsed_output` has the type `{ name: string; email: string; plan_interest: string; demo_requested: boolean } | null`. The `null` member means that code should check the value before reading `email` or any other property. A schema that is imported or generated gives no such inference, and `parsed_output` is typed as `unknown`.

The model in this example, `claude-opus-5-6`, is one of the models that support structured outputs with a raw schema. `claude-sonnet-5-6` and `claude-haiku-5-5` support the feature too.